The MIME type check in `read_resource`, the Python MCP client function from the Claude Academy course "Introduction to Model Context Protocol", decides what the function returns:

```python
if isinstance(resource, types.TextResourceContents):
    if resource.mimeType == "application/json":
        return json.loads(resource.text)

return resource.text
```

A `types.TextResourceContents` whose `mimeType` is `application/json` has its text parsed with `json.loads`, and the parsed object is returned. Any other resource comes back as the raw `resource.text`. One function therefore covers structured data like JSON as well as plain text documents.